# Keeping property names aligned in C# and Go

When a raw JSON schema is used with Claude structured outputs, the feature that makes Claude's response follow the schema you send, each property name appears in more than one place. The examples below use the keys `plan_interest` and `demo_requested`.

In the Claude C# SDK, `JsonOutputFormat.Schema` is a `Dictionary<string, JsonElement>` with JSON Schema keywords as keys. Names occur as members of an anonymous object and again in a string array:

```csharp
using System.Text.Json;
using Anthropic;
using Anthropic.Models.Messages;

var schema = new Dictionary<string, JsonElement>
{
    ["type"] = JsonSerializer.SerializeToElement("object"),
    ["properties"] = JsonSerializer.SerializeToElement(new
    {
        plan_interest = new { type = "string" },
        demo_requested = new { type = "boolean" },
    }),
    ["required"] = JsonSerializer.SerializeToElement(new[] { "plan_interest", "demo_requested" }),
    ["additionalProperties"] = JsonSerializer.SerializeToElement(false),
};

var client = new AnthropicClient();
var response = await client.Messages.Create(new MessageCreateParams
{
    Model = Model.ClaudeOpus5_6,
    MaxTokens = 1024,
    Messages = [new UserMessageParam { Content = "Lead: wants the Enterprise plan and a demo." }],
    OutputConfig = new OutputConfig { Format = new JsonOutputFormat { Schema = schema } },
});
```

The request needs three namespaces and one awaited `Messages.Create` call, with the dictionary placed inside `OutputConfig` and `JsonOutputFormat`.

The Claude Go SDK version adds a third place, the struct tags. In the schema map, a property reads `"plan_interest": map[string]string{"type": "string"}` or uses `"boolean"`, `"required"` is a `[]string`, and `"additionalProperties"` is `false`. The decoding struct repeats the keys:

```go
type Lead struct {
	PlanInterest  string `json:"plan_interest"`
	DemoRequested bool   `json:"demo_requested"`
}

for _, block := range message.Content {
	switch variant := block.AsAny().(type) {
	case anthropic.TextBlock:
		var lead Lead
		json.Unmarshal([]byte(variant.Text), &lead)
	}
}
```

Here the Go field is `PlanInterest`, and the tag ties it to the schema key. The type switch selects the text block, whose text holds the JSON. When you rename a property, change the properties entry, the required list and, in Go, the tag.